**Q: Does SearchFit SEO only generate structured data for articles? I run a shop with product pages and an FAQ, so I assumed it wouldn't cover me.**

It covers more than articles. The SearchFit SEO plugin for Claude Code has a `/generate-schema` command whose supported schema types include Article, Product, FAQ and HowTo, and its marketplace listing adds "and more". Product and FAQ are both named, so your product pages and your FAQ fit.

```
/generate-schema
```

The command's output is structured data in JSON-LD format, also called schema markup, and it is ready to paste.